Every term, a language school sorts its teachers by the language they teach, and the timetabling system already knows who belongs where. A developer there wants Claude Enterprise to mirror those lists without anyone retyping names.

Groups in Admin API user management fit this job, and two Enterprise Admin API key scopes control them. `read:rbac_groups` lets the sync job see the existing groups and who is in each one. `write:rbac_groups` lets it create a group when Portuguese is added, rename one, delete one for a discontinued language, and add or remove group members.

To compare the current state with the timetable and then apply the differences, the key should hold both scopes, since the write scope doesn't cover read endpoints. An organization owner can't select either one and needs to ask the primary owner.